**Getting PayPal code examples and integration guidance in Claude**

A developer working on PayPal checkout, card fields, payouts or webhooks may want code examples and recommended practices. The same applies to work on subscriptions, invoicing, disputes, Venmo, Pay Later, BNPL (buy now, pay later), APMs (alternative payment methods), or versions v5 and v6 of the JS SDK. In the PayPal plugin for Claude, all of these are among the listed uses of one skill that supplies integration guidance: `paypal-best-practices`.